The support queue at an invoicing startup is filling with complaints about its Claude integration, even though the engineers can find nothing broken in it. The founder wants to know what is going wrong.

Anthropic's "Complete Guide to Building Skills for Claude" lists what happens when an MCP integration, which connects Claude to a service, comes without skills, the instruction folders that capture workflows and best practices. Users connect the MCP but don't know what to do next. Support tickets arrive asking "how do I do X with your integration". Each conversation starts from scratch, and results are inconsistent because users prompt differently each time. Users also blame the connector when the real issue is workflow guidance. If the founder's tickets match that list, the guide's account points to missing workflow guidance and away from a fault in the connector.